Starting Real-Time Media Streams (RTMS) for a Zoom meeting can happen in two ways, according to the RTMS bot guide in the partner-built Zoom plugin from Anthropic's knowledge-work-plugins repository. Someone can start it by hand from the Zoom client, which means a bot does not have to trigger it through the API at all. To start it programmatically, the bot uses the REST API call shown here:

```
POST /meetings/{meetingId}/rtms
```